Patch notes for an online strategy game are drafted by the Claude API from a pile of developer commit summaries. Twice now, players have read about a balance change that never shipped. The community manager rereads every commit before publishing, which takes most of an afternoon.

Claude can run a first pass of that check on its own draft. After it generates the response, have it find a supporting quote for each claim. The rule that makes this work is firm: if Claude can't find a quote, it must retract the claim.

```text
Write patch notes from these summaries.
<commits>
{{COMMITS}}
</commits>
After writing, find a supporting quote for each claim.
Retract any claim you cannot support with a quote.
```

This verification step reduces hallucinated changes without guaranteeing that none slip through, so the manager should still validate the items players care about most.